Unlimited liability, assignment of intellectual property to the counterparty, and items on a playbook's "never accept" list are typical examples of issues that get escalated whatever the deal is worth. Claude asks a team for its own such triggers, along with the channel in current use, which might be a ticket, a standing meeting, email or Slack. It asks as well for a realistic response time, with end of week, 24 hours and same day as sample options. These questions belong to the escalation part of the cold-start interview in the commercial-legal plugin of Anthropic's claude-for-legal repository.